Asking Claude to add a site or more access to a widget it built for your iPhone or iPad wipes the counts, streaks, and lists you entered. So does a change that takes out your location, Claude, a connected app, or content supplied by a chat or scheduled task. Entries also vanish when you revoke the widget's access to an app, or disconnect or turn off an app it uses, including one its scheduled task uses if Claude listed it in the widget. These are data rules for custom widgets in Claude for iOS, in beta on Pro, Max, and Ultra plans.